Animations in Claude Science turn time-varying data into a result that plays beside a chat in Claude. A user attaches data that changes over time, or asks Claude to run a simulation, and then requests the animation, for example with "Animate how these cells close the wound." The viewer requires Claude Science to be added and the chat to be open on a computer. Two cautions apply: animations aren't available in the new version of projects (beta), and each animation file includes the data it shows, so it should be checked before the chat or the single result is shared.